**Q: Building the failure report for our Claude batch job in Java. I saw `failed.error().error()` in a snippet. Typo? And do expired items go in the same bucket?**

The doubled call is correct. For a Message Batches API request that errored, the Anthropic Java SDK exposes the error through two nested calls, `failed.error().error()`, inside the `errored()` branch. Expired requests are a separate outcome, reported by `response.result().expired()`, and they have to be resubmitted.

```java
String id = response.customId();
response.result().errored().ifPresent(failed ->
    System.out.println(id + ": " + failed.error().error()));
response.result().expired().ifPresent(expired -> System.out.println(id + ": expired - resubmit"));
```

In this code, `response` is one `MessageBatchIndividualResponse` from `client.messages().batches().resultsStreaming(batch.id())`. Collect the custom IDs from the expired branch so you know which requests to send again.